Geologists at a mining company have long used an organization skill called `core-sample-log`. A developer decides to fold the same capability into the field-report plugin, copies the skill in under its existing name, and uploads the build. The upload is refused with a conflict error.

This is `409 skill_name_taken` from the Plugins API for Claude Enterprise organizations. `POST /v1/organizations/plugins/{plugin_id}/versions` returns it when two conditions hold: the plugin is in the library marketplace, and the new version adds a skill that has an organization skill's name.

There are two ways forward. The developer can rename the skill in the plugin's files, for example to `core-sample-entry`, and upload again, which leaves the organization skill in place. If the plugin's copy is meant to replace the original, the organization skill can be removed in claude.ai instead. Waiting and retrying is the remedy for a different response, the `409` with no `error_code`.